**Our people use Claude Code, Cowork and Claude Science. Can one rule count connector calls across all their Compliance API local session transcripts?**

You need two rules, because the products call connectors (MCP servers) differently. Cowork and Claude Code call each connector tool under its own name, so the `tool_use` block's `name` has the form `mcp__<server>__<tool>`. Claude Science calls connectors from code that it runs through its `repl` tool, and no block is named after a connector. There you parse the JSON-encoded `input` string and match the code, for example `host.mcp("<server>", "<tool>", ...)`. A Python sketch for an untruncated `tool_use` block:

```python
import json

def uses_connector(block):
    if block["name"].startswith("mcp__"):
        return True
    if block["name"] == "repl":
        return "host.mcp(" in str(json.loads(block["input"]))
    return False
```

These endpoints are for Claude Enterprise organizations.